A developer building a customer service agent, a creative writing tool or a coding assistant on Claude can hit the same problem: the conversation runs long enough to exceed context limits, and details that mattered earlier drop out. Keeping continuity and quality in these apps depends on managing session memory, meaning a condensed record of the conversation that survives when the full history no longer fits. The Claude Cookbook covers this for Python developers using the Anthropic SDK in its recipe "Session memory compaction," published January 16, 2026.